**Keyword matching is too crude for what I need. Can a listener in the email-agent demo ask Claude to judge an email and return typed data?**

Yes, through `context.callAgent<T>(options)`. Listeners in the Claude Agent SDK email-agent demo are event-driven TypeScript scripts, and this method on their handler's context calls Claude for complex analysis and returns a structured response. You supply a prompt containing the email content, a JSON Schema describing the object you want back, and a model:

```typescript
const result = await context.callAgent<ResultType>({
  prompt: "Your prompt here with email content",
  schema: {
    type: "object",
    properties: {
      field: { type: "string" }
    },
    required: ["field"]
  },
  model: "haiku"
});
```

The `model` value can be `"haiku"`, `"sonnet"` or `"opus"`. It is optional and defaults to haiku for speed.